Commit-ready fixes with the dependency analysis already done: that is what engineers are handed for AppSec findings, short for application security findings, in place of a vulnerability report and a problem they must solve themselves. By this account, what remained for them afterward was "the work that actually requires human judgment." The claim comes from Damiano Bolzoni, who co-founded the cybersecurity company Kai and serves as its CTO, and it concerns Kai's autonomous defense platform, which uses Claude as its analysis layer.